A reviewer looking for Safety Case files in your own bucket should start with your Anthropic organization ID, because Enterprise Frontier Safeguards (EFS, beta) uses that ID as the name of the folder that holds them. Inside it, the paths follow patterns such as `review-cases/<id>.json` and `review-responses/<case_id>.json`. Written out in full for EFS customer-owned storage on Claude Platform, these become `<organization ID>/review-cases/<id>.json` and `<organization ID>/review-responses/<case_id>.json`.